`computer_20251124` is a computer use tool version that Claude Sonnet 5.5 and Claude Haiku 5.5 accept on Amazon Bedrock, but Claude Sonnet 5.6 answers it with a 400 error. The same error applies to every other earlier version of the computer use tool. Claude Sonnet 5.6 does support computer use, through the `computer_toolset_20260801` toolset, so Bedrock code migrating from either of those 5.5 models has to switch to it.